**Q: I need to take a deploy tool away from Claude partway through a run. Dropping it from `tools` seems obvious, but is there a proper way?**

Leave `tools` alone and append a system message that contains a `tool_removal` block. Its counterpart, `tool_addition`, brings in a new tool the same way. Either one needs a beta header on the Claude API request, and you send the header that applies to your case.

On models with preserved thinking, where Claude keeps its earlier thinking across requests, removing, adding, or changing a non-deferred tool in `tools` makes the existing thinking invalid, since `tools` precedes all of it. Appending the change avoids that. Follow the same procedure when an MCP server or a plugin connects during the conversation.